**Code review: onboarding script for Claude Code behind an LLM gateway**

The script routes Claude Code through an LLM gateway that forwards requests to Amazon Bedrock.

```bash
# Route Claude Code through the gateway (forwards to Amazon Bedrock)
export ANTHROPIC_BASE_URL="https://gateway.example.com"
# After setup: try web search, Remote Control, and messaging your other laptop
```

**Comment 1: web search.** Behind a gateway, feature availability follows the provider that receives the forwarded requests. Amazon Bedrock has no web search, so the comment should recommend the WebFetch tool with a specific URL. It should also say that Bedrock lacks fast mode, Advisor, Channels, the analytics dashboard, server-managed settings, the `/design-sync` and `/import` commands, and every feature that requires a Claude subscription.

**Comment 2: Remote Control.** Changing the gateway's upstream provider would not bring this back. `ANTHROPIC_BASE_URL` points at a host other than `api.anthropic.com`, and in that case Claude Code itself turns off features such as Remote Control, whatever the gateway forwards.

**Comment 3: messaging another laptop.** Cross-session messaging lets Claude locate cloud sessions and sessions on other machines only from a session connected to Remote Control. That connection needs a claude.ai sign-in and the other Remote Control requirements, so please remove this suggestion.

**Comment 4: forwarding.** If the gateway later targets a provider that offers the Advisor, confirm that it passes requests through intact, because the Advisor and some other features work only under that condition. The Advisor is deprecated and turns off starting in January 2027.